The `system` parameter of `client.messages.create` is where the Claude Cookbook guide "Summarization with Claude" assigns Claude a role for summarizing legal documents. Its value casts `claude-sonnet-5-5` as a legal analyst, while the summarization instruction and the document itself travel separately in the user message. With the Anthropic Python SDK, the role is passed as a plain string:

```python
response = client.messages.create(
    model="claude-sonnet-5-5",
    max_tokens=8192,
    system="You are a legal analyst known for highly accurate and detailed summaries of legal documents.",
    messages=[{"role": "user", "content": prompt}],
    stop_sequences=["</summary>"],
)
```